Claude Opus 5.5 was priced at list in Anthropic's prompt cache duration measurement, run September 19 and 20, 2026. Prompt caching stores repeated context for reuse, and writing to it is priced by how long the entry lasts. The rates per million tokens were:

| Token type | USD |
| --- | --- |
| Input | $4 |
| 5-minute cache write | $5 |
| 1-hour cache write | $8 |
| Cache read | $0.20 |
| Output | $20 |

Anthropic applied these Claude Opus 5.5 rates to each response's `usage` fields.